**I've been rationing `cache_control` markers because I figured each one adds a fee. Am I saving anything?**

There is no per-marker fee to save. In Claude API prompt caching, the breakpoints that `cache_control` defines are free, and how many you use has no effect on pricing.

Your bill comes from three kinds of tokens. Content written to the cache is charged at the write rate, which is 25 percent more than base input tokens for the 5-minute lifetime. Content read from the cache is charged at a fraction of the base input price that varies by model. Uncached content is billed as regular input tokens. What counts is the amount of content cached and read, so choose breakpoints, up to the limit of 4, by how your prompt is structured.